Why does a music label's metadata-cleanup process stay alive and silent after the agent has given up on an error? The basic loop for following dynamic workflow runs in Claude Managed Agents (beta) leaves an idle only on `end_turn` with no run open. A `session.status_idle` whose stop reason is `retries_exhausted` (the agent gave up on an error) or `budget_reached` (the session paused at its budget) passes through, and the loop waits on. The developer adds that handling in the idle branch, shown here in TypeScript:

```typescript
case "session.status_idle":
  if (openRuns.size === 0 && event.stop_reason.type === "end_turn") break loop;
  // Add handling for budget_reached and retries_exhausted here.
  break;
```

After `retries_exhausted`, wait for the next idle if the session returns to `running` by itself. Otherwise send a `user.message`, or read each run's result from `workflow_run.status_ended`. A run that ends while the session is paused at its budget gets the agent's turn only once the budget is raised or removed.